**Choosing when an organization's mod receives an event**

At fixed moments, for example just ahead of a tool running, Claude Code raises an event and hands it from one mod to the next. Mods are plugins that run code inside Claude Code. An organization's mod stored in a local directory, once it counts as the organization's, is ahead of users' mods without further setup. To state the position explicitly, an administrator writes the mod's id, plugin name then `@` then marketplace name, into managed settings: `prependPlugins` for before users' mods, `appendPlugins` for after.

```json
{
  "appendPlugins": ["acme-guard@acme-tools"]
}
```